Support tickets at Inês's software company name a customer, and she needs the workspaces that go with that customer's user profile. Her script downloads every workspace and discards most of them.

A server-side filter fits better. Version 1.18.0 (2026-12-07) of the Anthropic TypeScript SDK added a `user_profile_ids` filter for listing workspaces, so after upgrading she passes the profile IDs to the list call and deletes her own filtering step.

Three other additions arrived in 1.18.0. Workspaces gained the `storage_capacity_reached` error code, which her script's error handler should recognize. Organization skills analytics gained `plugin_id`, useful to a colleague who reports on skill use by plugin. The eligibility list methods on beta user profiles (list, retrieve, download) gained typed errors.